**I hit my spend cap in Claude Enterprise. Who do I ask for more?**

You can ask from inside the product. A Claude Enterprise member who reaches their spend cap, the monthly limit on their usage, sees an in-app prompt to request more. Your request routes to your organization's Admins and Owners, who approve or deny it. Your usage stays paused in the meantime and resumes when an approved request lifts the limit or when the limit resets with the new month. Some large organizations send cap increase requests through their own ticketing instead, so check whether yours has its own route.